A conference organizer's sponsor-prospecting agent, powered by `claude-opus-5-6`, leaves company sites open as it goes. By afternoon it has 130 tabs, some with enormous tracking links, and the developer needs to know the ceilings.

The Claude API enforces them on the `browser_state` block, which the browser use tool (`browser_toolset_20260801`) uses for tab reports:

- No more than 100 tabs and 200 state changes per block.
- At most 4,096 characters for each `tab_id`, `title`, and `url`.
- No control characters, newlines among them, and no Unicode line or paragraph separators in those values.

Because `tabs` must be the complete inventory, the session has to stay at 100 open tabs or fewer. Fitting inside the limits says nothing about safety: they are a minimum, not a defense. Titles and URLs come from the pages and still carry prompt-injection risk.